With **Linked accounts** open in Anthropic's Verification Portal, the owner of a podcast-editing service is one click from connecting the AWS account that calls Claude on Amazon Bedrock. The company's plan for that account includes zero data retention (ZDR).

The owner should close the page. A platform that wants ZDR or Enterprise Frontier Safeguards for an AWS account must always start that account's link from AWS instead of from the Verification Portal. The portal is the usual starting point for linking a cloud account so that user profile IDs on its requests are recognized, but these two cases take the other route.

The next step is to ask the company's Anthropic account team how to start the link from AWS. Getting the starting point right matters, because a platform can't unlink an account itself.